**The `ui_states` table and state persistence problems**

The `ui_states` database table is the first thing to check when UI state does not persist in the email agent demo (anthropics/claude-agent-sdk-demos), which stores state in SQLite. If the table is missing, run the migration. Next, verify that the state ID is consistent across the get and set calls. The state update logs in `.logs/ui-states/` are the third place to look.

```typescript
const stateId = 'my_state';
const state = await context.uiState.get<MyState>(stateId);
await context.uiState.set(stateId, newState);
```